Where does extra effort pay off on Claude Fable 5.2? Effort is the setting for how much the model thinks, and the step up from `medium` improved results on most coding and knowledge-work evaluations Anthropic follows. Further increases help unevenly, depending on the task. Most of the benefit therefore arrives at `high`. Since reaching it takes additional tokens and time, any workload whose eval results stay steady at `medium` should run at `medium`.